Customers of a trip-planning app sometimes receive half an itinerary marked "complete". The Java backend stops listening to its Claude Managed Agents session as soon as the session reports that it is no longer busy.

That report is a session idle event, and it does not always mean the work is finished. The event carries a stop reason. When the reason is `requires_action`, the session is waiting on the client, for example for a decision on a paused tool call, so the client should keep streaming. In the Anthropic Java SDK, test the reason before leaving the loop:

```java
try (var stream = client.beta().sessions().events().streamStreaming(session.id())) {
    for (var event : stream) { // Java SDK 3.3.0+
        if (event.isSessionStatusIdle()) {
            if (!event.asSessionStatusIdle().stopReason().isRequiresAction()) break;
        }
    }
}
```

The loop now exits only on other idle stop reasons. The backend answers each paused call at its own tool-use event in the same loop.